**Can I really write `await` outside a method?** *Back in my day you wrapped async calls in a method first. Trying the Claude API from C# now.*

You can, when `Program.cs` consists of top-level statements, meaning code written directly after the `using` lines. Calls in the Anthropic C# SDK such as `client.Messages.Create(...)` and its beta counterpart `client.Beta.Messages.Create(...)` are awaited, and that `await` sits right at file level:

```csharp
using System;
using Anthropic;
using Anthropic.Models.Messages;

AnthropicClient client = new();

var reply = await client.Messages.Create(new MessageCreateParams
{
    Model = "claude-opus-5-6",
    MaxTokens = 1024,
    Messages = [ new UserMessageParam { Content = "Name three rivers" } ],
});

Console.WriteLine(reply);
```

For a first look at what came back, you don't need to pick the result apart either. Passing the returned object to `Console.WriteLine` prints it whole.